**Q: What am I agreeing to with that checkbox when creating a Linked billing app, and what happens if I skip the screens after it?**

The checkbox, **I accept Linked Billing Terms on behalf of** your organization, accepts the Linked Billing Beta Terms. Selecting it and clicking **Continue** is a required part of creating the app in the Claude Console.

The next two screens can wait. Click **Skip for now** when the dialog box asks for client authentication, and click it again on the **API authentication** screen. The Console still creates the app. You fill in both sets of settings later, and until you do, the app's page displays warnings about what to set up next. Linked billing is in beta on the Claude API.